**Q: I chose Fable in Claude Code's `/advisor` picker, but the choice didn't stick. Is my settings file broken?**

Probably not. If your account requires the usage-credits consent and you haven't accepted it yet, picking Fable in `/advisor` saves nothing, and Claude Code tells you to run `/model fable` first. That command is where you accept the consent:

```
/model fable
```

Once you have accepted, open `/advisor` again and select Fable as the model that answers Claude's calls to the server-side advisor tool. Using Fable as advisor also requires Fable access. A pick from a Remote Control client or a session attached to a remote worker applies only to that session. The advisor is deprecated and turns off starting in January 2027.